**How can I tell from usage numbers that automatic caching on the Claude API is being wasted on my prompts?**

Compare two fields in the response's `usage` object over several requests. `cache_creation_input_tokens` counts tokens written to the cache, and `cache_read_input_tokens` counts tokens served from it. The telltale pattern is that writes show up on every request while reads never cover the full prefix the requests share.

That signature points to a breakpoint sitting after unique content. Automatic caching, the top-level `cache_control` field, puts the breakpoint on the last cacheable block, so a prompt ending in retrieved rows or a one-off question keeps writing bytes that are never reused. Put an explicit `cache_control` marker at the end of the shared portion instead.